`@Claude` works for people from the other company in a Slack Connect channel where Claude Tag is on. A Slack Connect channel is one your Slack workspace shares with another company. Those people can talk to Claude by mentioning `@Claude` or by replying in a thread Claude is part of, and Claude answers them. What Claude posts can be read by everyone in the channel, the other company's people included. On the Enterprise plan, the **Restrict to roles with Claude Tag access** toggle limits who can use Claude there.